**One of my two tools is slow. Can I return the fast result first?**

*Claude requested `web_fetch` and two of my functions at once. I replied with the first result only and got "`tool_use` ids were found without `tool_result` blocks immediately after: toolu_...". I expected a complaint about the fetch, if anything.*

Partial answers aren't accepted. That message is the Claude API's client tool error, and it's raised earlier than the error about an unresolved server tool call, which is why the fetch goes unmentioned. Three kinds of follow-up trigger it:

- one that answers only some of the client `tool_use` IDs, as yours did
- one that puts other content ahead of the results
- one that has no `tool_result` blocks at all

Wait for both functions, then send one user message holding only a `tool_result` block for each client `tool_use` block.